The 3-statement-model skill in Anthropic's model-builder plugin lists six formula integrity checks for Claude to run before relying on template outputs. Trace precedents to verify a formula references the correct inputs. Trace dependents to verify key inputs flow to the expected output cells. Step through complex calculations with Formulas → Evaluate Formula. Check for hardcodes, since projection formulas should reference assumptions. Test with simple known values. Finally, under the label cross-tab consistency, ensure the same formula logic applies across all projection periods.